A controller spends the last day of the close adjusting crypto records in TRES Finance. She fills in missing prices, records a new year-end value for one holding, and chooses which purchase a particular sale should draw from. She then wonders whether another step comes before she reads the gains. The tres-cost-basis skill in the TRES Finance plugin for Claude Code tells Claude to suggest triggering a cost basis recalculation after each of these three kinds of change: bulk fiat edits (`bulkFiatEdit`, which sets unit prices over a date range), creating a reevaluation (`createReevaluation`, which adjusts the fair market value of inventory lots), and setting spec-ID rules (`setSpecIdRules`, which picks the acquisition lot used for a disposal). Claude offers it as a suggestion. Before a calculation can run, the organization must have a cost basis strategy defined, such as FIFO.